# Worked Example: A Claude API Workspace Rejects Cache-Heavy Requests

**The situation.** A team's requests in one Claude API workspace are being rejected, although the organization's input-token rate limit still has room. Most of the input in those requests consists of cache reads, which is input read from the cache.

**Step 1: look at the workspace's own limits.** The List Workspace Rate Limits endpoint lists them:

```
GET /v1/organizations/workspaces/{workspace_id}/rate_limits
```

Suppose that this workspace has a limit of type `input_tokens_per_minute`.

**Step 2: recall how the organization counts.** On current Claude models, an organization's input-token limit usually has the type `input_tokens_per_minute_cache_aware`. That type ignores cache reads. The type `input_tokens_per_minute`, by contrast, counts all input tokens, and cache reads are included.

**Step 3: count the same traffic both ways.** Take an illustrative minute with 100,000 input tokens, of which 90,000 are cache reads.

- The workspace's `input_tokens_per_minute` limit counts all 100,000 tokens.
- A cache-aware organization limit leaves out the 90,000 cache reads and counts 10,000 tokens.

**Step 4: explain the rejection.** If the workspace limit were lower than 100,000 and the organization's limit were well above 10,000, this traffic would exceed the first limit while using little of the second. The outcome follows from the counting rule: since cache reads count toward an `input_tokens_per_minute` workspace limit, such a limit can turn away requests that read mostly from the cache even when the organization has capacity left under its own limit.